**Which path do Messages API requests use on Amazon Bedrock?**

*Last time I touched Claude on Bedrock it was all `InvokeModel`. I figured Messages API calls go through that too. Do they?*

They have their own endpoint. Claude in Amazon Bedrock serves the Messages API on `bedrock-mantle`, at this path:

```
/anthropic/v1/messages
```

That endpoint runs on AWS-managed infrastructure, and authentication and billing are AWS-native.

`InvokeModel` belongs to a different endpoint, `bedrock-runtime`, along with the `Converse` API. If you want the same Messages API shape that you use with the Claude API, target `bedrock-mantle`.